**Decision guide: controlling tools and web access in Claude Managed Agents**

Three separate questions come up when deciding what a Claude Managed Agents agent can do, and each has its own feature.

**Which tools exist?** The product ships a built-in toolset, and it also accepts custom tool definitions. Start from the built-in toolset and write a custom definition when the work calls for a tool of your own.

**How is permission for a tool handled?** This is the job of permission policies, which come in three types:

| Policy type | Note |
| --- | --- |
| `always_allow` | One of the three types |
| `always_ask` | One of the three types |
| `auto` | Has three outcomes |

Policies have per-tool config, so permission is something to think through tool by tool. The event fields tied to this feature are `evaluated_permission` and `evaluation`.

**Which websites can web search and web fetch reach?** Use the domain restrictions `allowed_domains` and `blocked_domains`. These fields follow rules and can produce validation errors. They are also not the only controls in play: `allowed_hosts` and the organization's web settings in the Console apply in a session too.

As an example, a developer who wants research limited to certain sites should reach for `allowed_domains`, while one who is choosing between `always_allow` and `always_ask` for a tool is working in permission policy config.